**Q: Does Anthropic have any kind of written guide on building AI agents for a business setting? I'd like something from them directly.**

It does. Anthropic published a guide on claude.com under the title "Building Effective AI Agents: Architecture Patterns and Implementation Frameworks". The guide is aimed at enterprise AI transformation, and its introduction invites readers to "Accelerate your enterprise AI transformation with proven strategies from Anthropic's customers and internal teams." The strategies in it therefore come from two places: Anthropic's customers and the teams inside Anthropic itself. The page lists it as a 63 min read, and it is at https://claude.com/resources/guides/building-effective-ai-agents.